**Q: I know we blocked this connector in our Claude Enterprise org, but my call to `/v1/organizations/connector_request_blocks/...` gives a 404 as though the route isn't there. Do I have the URL wrong?**

Look at your headers first. Every request to Get Connector Request Block (`GET /v1/organizations/connector_request_blocks/{directory_connector_id}`) must carry the Connectors API beta header:

```
anthropic-beta: ce-connectors-2026-09-16
```

Leave it off and the Claude API answers `404`, exactly as if the endpoint did not exist. The endpoint also uses `404` for a connector that is not blocked, so the status code alone does not separate the two cases. The Connectors API is in beta and open to Claude Enterprise organizations only. Claude Platform (Claude Console) organizations and organizations with HIPAA readiness enabled do not have it.